An IT administrator named Omar, an Owner in his firm's Claude Enterprise organization, switched memory off for everyone last month. He then ran a data export and was surprised to find memory content in it. The firm uses Claude's legacy memory experience, which remains in a small number of Team and Enterprise organizations.

What he saw is expected. Disabling memory at the organization level, through the "Generate memory from chat history" toggle in Organization settings > Capabilities, stops Claude from using and generating memory. It does not delete existing memory synthesis data, the summaries of insights already built from users' chats, and it does not remove memory from data exports.

This also means the change is reversible. If Omar or another owner re-enables memory, Claude can use the existing synthesis again.